**Q: I already have a priorities doc that Claude made for me. Now I'd like a checklist version the whole team can tick off. Do I need to open a new chat and paste everything in again?**

No, stay where you are. You can create additional artifacts (docs, trackers, dashboards, and similar items that Claude builds from a chat) from the same conversation. Ask something like: "Build a tracker from this doc with checkboxes for each priority. Make sure the check marks update and save so the whole team sees the same list, even after closing."

The second sentence of that request asks Claude for check marks that persist and are common to the whole team. What you can make and share depends on your Claude plan.